**Troubleshooting: a team member cannot get the ToolUniverse extension**

*Symptom.* A researcher in a Claude Team or Enterprise organization wants the ToolUniverse scientific tools in Claude but cannot access the extension.

*Background.* ToolUniverse is a desktop extension for the Claude Desktop App. On Team and Enterprise plans, setup has two parts: an Organization Owner makes the extension available to the organization, and each user then installs it from inside the app. Either part may be missing.

*Check 1: the allowlist.* The Desktop Extension Allowlist restricts which desktop extensions users can access. The Organization Owner opens Admin settings > Connectors, clicks the "Desktop" tab at the top and looks at the "Allowlist" toggle.

*If "Allowlist" is on,* ToolUniverse has to be added. The owner clicks "Browse", types "ToolUniverse" in the search field, clicks ToolUniverse and then clicks "Add to your team". Afterwards, the owner tells the team to download the Claude Desktop App and install the extension themselves.

*If "Allowlist" is off,* the owner has nothing to add. All users in the organization can already reach the Desktop Extension directory, so move on to the second check.

*Check 2: the user's own installation.* Making the extension available is the owner's step, and installing it is the user's. The researcher downloads the Claude Desktop App, navigates to Settings > Extensions, clicks "Browse extensions", picks "ToolUniverse" and clicks "Install".